**Q: Can I approve for the Claude Approvals check with a comment? I tried "@claude approve, looks good!" and I'm not sure that's right.**

You can, but drop the extra words. The command has to be the comment's only text, posted as a new comment by someone with write access:

```
@claude approve
```

In that form it can count as your approval of the latest commit, for the **Claude Approvals** check. If you want to name a specific commit, add that commit's full SHA to the command. The SHA is optional in general but required on a pull request from a fork. A 😕 reaction on your comment would mean the command wasn't carried out in full.